**Opening the Amazon Bedrock wizard when already signed in**

A signed-in Claude Code user lands on the chat prompt and does not get the login prompt where Amazon Bedrock could be chosen. A slash command opens the wizard from that chat prompt. Looking for it in the command menu may turn up nothing, because Claude Code leaves it out of the menu as long as `CLAUDE_CODE_USE_BEDROCK=1` has not been set. The command still works if you enter its whole name, which is `/setup-bedrock`.